Building a new PDF or editing an existing one from JavaScript calls for a library that does both, and Anthropic's PDF skill reference (`skills/pdf/REFERENCE.md` in anthropics/skills) documents one that it describes as usable in any JavaScript environment. It is MIT-licensed and is called pdf-lib. Its examples that load or merge files import only `PDFDocument`, while the example that draws styled content also imports `rgb` and `StandardFonts`.

```javascript
// Loading or merging
import { PDFDocument } from 'pdf-lib';
```

```javascript
// Creating with fonts and colors
import { PDFDocument, rgb, StandardFonts } from 'pdf-lib';
```